After a long session of approving lists and editing emails between appointments, a physical therapy equipment reseller has lost track of what went out and what is still waiting on her.

A run of the grow-pipeline skill in Anthropic's small-business plugin ends with a one-paragraph recap that answers this. It covers five things: what the market read said, how many prospects made the list and how the list was built, how many messages were drafted versus sent and to whom, what was written to the CRM, and what still needs the owner.

The drafted-versus-sent count matters because messages remain drafts until the owner explicitly approves a batch, and CRM writes need their own yes. From the recap she can see which of those decisions she has made and which are still open.